**Two deploy routines in one repository**

Kwame works in a large repository that holds several apps. The top level has general release instructions, and the web team keeps its own in a subfolder. Both folders are called `deploy`, and he needs to run the web team's version from the repository root.

Claude Code resolves this through the naming rule for nested skills. When a skill in a nested `.claude/skills/` directory has a directory name that clashes with another skill, its command becomes the subdirectory path relative to the working directory, then a colon, then the skill directory name:

```
.claude/skills/deploy/SKILL.md           → /deploy
apps/web/.claude/skills/deploy/SKILL.md  → /apps/web:deploy
```

Kwame types `/apps/web:deploy` to run the web team's procedure. The path part keeps its slashes, and this prefixed form is the rule for clashing names.